**My old notes say to use `ignorePatterns` to hide files from Claude Code. Still the way to go?**

No, `ignorePatterns` is deprecated, and `permissions.deny` has taken its place. Express each file or folder you want hidden as a permission rule string in that array, which can go in your user, project, local or managed settings file:

```json
{
  "permissions": {
    "deny": ["Read(./secrets/**)"]
  }
}
```

Claude Code keeps matching files out of discovery and search results, denies reads of them, and blocks Edit and Write on those paths. Scripts that open files on their own can still reach them unless the sandbox prevents it.